**How the Slack plugin's `find-discussions` command gathers its material**

Anthropic's knowledge-work-plugins repository on GitHub includes a partner-built Slack plugin, which connects Slack with Cursor IDE and Claude Code through an MCP server. One of its commands, stored at `partner-built/slack/commands/find-discussions.md`, is called `find-discussions`. Its front matter states its purpose:

```
---
description: Find discussions about a specific topic across Slack channels
---
```

The command is a set of written instructions for Claude. It does not fix the subject in advance. The topic arrives through `$ARGUMENTS`, the placeholder that holds the topic the user supplies.

Collection happens in two stages. The first stage is search, carried out with the `slack_search_public` tool. Claude is told to phrase the topic as a natural language question on the first attempt in order to get semantic results. A keyword search is the second attempt, and it is conditional: Claude follows up with key terms taken from the topic only if the semantic results are sparse.

The second stage is reading. For the most relevant results, the command directs Claude to call `slack_read_thread` and fetch the full thread conversation. The stated reason is to "capture the complete discussion context." This step applies to the most relevant hits rather than to every message the search returns.

The two tools therefore have distinct jobs in `find-discussions`. `slack_search_public` locates messages that match the topic, and `slack_read_thread` retrieves the whole conversations for the strongest of those matches.